**Exercise: extend a Python refusal check into a custom retry on Claude**

*Starting point.* This Claude Python SDK code detects a refusal, the response that the Messages API returns when a safety check declines a request.

```python
import anthropic

client = anthropic.Anthropic()

response = client.messages.create(
    model="claude-opus-5-6",
    max_tokens=1024,
    messages=[
        {
            "role": "user",
            "content": "How do I prevent buffer overflows in C?",
        }
    ],
)

if response.stop_reason == "refusal":
    details = response.stop_details
    explanation = details.explanation if details else None
    print(explanation or "This request was declined.")
else:
    for block in response.content:
        if block.type == "text":
            print(block.text)
```

*Question 1.* Which two gaps does the refusal branch guard against?

*Answer.* It covers a missing `stop_details`, through `if details else None`, and a null `explanation`, through the `or` default.

*Question 2.* The team needs custom logic to pick the next model. Which approach fits, and where does it go?

*Answer.* Writing your own retry fits. It belongs in the refusal branch and sends the same request to a model other than `claude-opus-5-6`, which would usually decline again.

*Question 3.* What does that approach ask of the team beyond the code?

*Answer.* The retry has to redeem fallback credit to avoid paying for a second cache write.

*Question 4.* The team later turns on Resumable Messages. What changes?

*Answer.* The block that the refusal interrupted no longer appears in `content`. The response can include a token for resuming on another model, and this token takes the place of the fallback credit token, so the retry code must be updated to expect it.